An accountant who writes one article a month for her firm's website keeps producing pieces that ramble and end abruptly. The blog post template in the `content-creation` skill, part of Anthropic's marketing plugin in the anthropics/knowledge-work-plugins repository, gives her five parts, each with a size. The headline is clear and benefit-driven, includes the primary keyword (the main search term the post targets), and aims for 60 characters or less for SEO. The introduction runs 100-150 words. The body has 3-5 sections. The conclusion takes 75-100 words, summarizes the key takeaways, reinforces the main message and includes a call to action, which fixes her abrupt endings. The fifth part is a meta description under 160 characters that includes the primary keyword and compels the click.